The `anthropic-sdk-rust` repository names three tools to call directly for a quick check:

```
cargo fmt
cargo clippy
cargo test
```

`./scripts/lint` and `./scripts/test` also run without the default features. Examples in the README and in doc comments compile as doc tests. `tests/resources` needs the mock server, and everything else in `tests/` needs nothing running. With `SKIP_MOCK_TESTS=true`, the tests in `tests/resources` return at once and check nothing.